**On Windows I mapped our share to Z: and ran `/add-dir` in my Claude Code session, assuming that would let Claude publish artifacts from it. Still refused. Why?**

Adding the drive mid-session with `/add-dir` isn't enough. Claude Code lets Claude publish artifacts directly from a network share on Windows only when the share is mapped to a drive letter and that drive is passed at startup with the `--add-dir` flag. In PowerShell, for example:

```powershell
net use Z: \\server\share
claude --add-dir Z:\
```

In a session launched this way, Claude can publish files from that drive. Otherwise a `\\server\share` path gets `Not published: that file is on a network share`. Since your drive is already mapped, start Claude Code again with the flag.